Before building a report on connector usage with the Claude API, check two things: that the organization is on a Claude Enterprise plan, and that the API key holds the `read:analytics` scope. An Enterprise plan alone is not enough without a suitably scoped key, and the scope does not replace the plan requirement. These are the prerequisites for calling the beta Get Connector Usage endpoint at `GET /v1/organizations/analytics/connectors`.